After a birdwatcher logs in to a sightings diary a second time with her Claude account, the server's saved credential from last month stops working. Oddly, the same thing didn't happen to another member who also logged in twice.

Both results fit signing in with Claude, a Claude Platform beta. Each member has a sign-in connection, the lasting link between the app and their account, and a repeat sign-in affects it in one of two ways:

* **With offline access:** the connection keeps its ID and adopts the new scopes, and the earlier tokens end.
* **Without offline access:** neither the connection nor its tokens change.

The birdwatcher's second sign-in included offline access, which retired the old refresh token. The diary's fix is to overwrite the stored value each time, keeping only the user's newest refresh token.